**Q: I'm new to this and trying to picture the flow. When the `review-pr-ci` command from the Claude Cookbooks repository runs on a pull request, what happens from start to finish?**

The `review-pr-ci` command in anthropics/claude-cookbooks, which is built for CI and automated use, lays out four steps. First, Claude gathers context about the pull request by fetching its details and diff. Second, the code changes are reviewed, with the work delegated to a `code-reviewer` agent through the Task tool. Third, Claude determines the review outcome from those findings, choosing among APPROVE, REQUEST_CHANGES and COMMENT. Fourth, Claude posts the review to GitHub with `gh pr review`. The file titles these steps "Gather PR context", "Review the code changes", "Determine review outcome" and "Post the review".